# Side by side: how tool call frames and file frames depart from the prompt frame

Anthropic sends three kinds of request, called frames, to the AI security server behind Inference hooks (Claude Enterprise organizations only). All three share one endpoint, one set of headers and one signature. The prompt frame, which carries the conversation before a model call, is the baseline for the other two.

| | Tool call frame | File frame (file checks, beta) |
| --- | --- | --- |
| `type` | `"tool_call"` | `"file"` |
| Top-level fields | Same as the prompt frame | Adds `file`; has no `messages` or `model` |
| `messages` | Only the newest `assistant` message | Absent |
| `session_id` | Equal to the prompt frame's, where set | Whatever the app sent, or `null` with no session |

**The shortened `messages` array.** The single `assistant` message holds any `text` blocks plus one `tool_use` block per listed call, in the order they were produced. History is left out because the prompt frame sent before that model call already delivered it. Take the last entry rather than the first, since the protocol may later insert earlier messages ahead of it.

**The extra object on each call.** Only in a tool call frame does a `tool_use` block include `tool_info`, which tells you who runs or provides the tool and says nothing about what the tool can reach. `type` is always there. `tool_type` appears on every platform tool and some client tools, `toolset_name` on some tools, `origin` on some third-party tools, and `verified_origin` whenever `origin` does. Unknown or inapplicable fields are omitted, never `null`.

**Identifiers.** A tool call frame has a `request_id` of its own, opaque like the prompt frame's. In a file frame, `session_id` proves neither that the conversation exists nor that the member owns it, so keep it out of your rules.